**Question:** I assumed browser automation meant explaining every button to the tool. With Claude in Chrome, do I have to describe what each control on a page does?

**Answer:** No. Claude in Chrome, the Chrome extension for paid Claude plans, looks at your browser and recognizes the interface much as you do: it picks out buttons, forms, navigation menus and content areas. It also understands the purpose of controls. It knows that clicking "Archive" in Gmail takes an email out of the inbox, that "Share" in a document grants other people access, and that a form field labeled "Email" expects an email address. So a request to archive messages from a certain sender doesn't need an explanation of what the Archive button is for.